**Worked example: matching a marketer's tasks to Adspirer Advertising Agent**

Suppose a marketer at an online shop is planning a new campaign and is reading the Claude marketplace listing for Adspirer Advertising Agent, a plugin that runs ad campaigns from Claude through Adspirer's hosted MCP (Model Context Protocol) server. The marketer checks each planned task against what the listing claims.

*Task one: choose keywords.* The marketer wants to know what a click costs and how many searches a term draws. The listing covers both, since it offers keyword research with live CPC (cost per click) and search volume.

*Task two: start the campaigns.* The plan includes pay-per-click ads, paid posts on social networks and ads sold by retailers. These correspond to the three types that the listing says the plugin can launch: PPC, paid social and retail media.

*Task three: judge the results.* The marketer's report needs revenue compared with spend, which is ROAS (return on ad spend), and spend as a share of ad-driven sales, which is ACoS (advertising cost of sales). It also needs CPA (cost per acquisition), CTR (click-through rate) and cost per lead. The listing says that the plugin tracks all five.

*Task four: improve what is running.* Once numbers arrive, the marketer wants to adjust the campaigns. The listing pairs "launch" with "optimize" for the same three campaign types, so this task is also among its stated abilities.